# Briefing: the deep-review skill and why descriptions matter in Claude Code

**Subject.** Anthropic's April 7, 2026 guide to Claude Code subagents includes an example skill called deep-review, intended for comprehensive code review. A skill is a reusable workflow that Claude loads on demand, and a subagent is an isolated Claude instance that does a task and returns only its result.

**What it does.** Typing `/deep-review` starts a three-part subagent analysis of the code.

**How else it starts.** The skill's description mentions reviewing staged changes before commits. As a result, Claude can reach for it automatically when that situation comes up, without the slash command.

**The same principle for custom subagents.** User-defined specialist agents are routed in a similar way, because the description field is what Claude consults to decide when to delegate. The guide advises spelling out trigger conditions and not just a capability, and gives this pair:

- Routes better: "Reviews code for security issues before commits"
- Routes worse: "security expert."

Like the deep-review description, the stronger wording ties the work to a specific moment, the point before a commit.

**What a skill can contain.** A skill is a directory rather than a single file. Besides `SKILL.md`, the directory may include templates for Claude to fill in, example outputs that show the expected format, or scripts that Claude executes during the workflow. The legacy `.claude/commands/` format offered none of this room: it was one flat file, and everything had to be written into the prompt itself.